Two teams at a board-game publisher use Claude Models on Google Cloud. The rules-question bot uses the Anthropic managed form. The translation checker uses the Google managed form, calling Claude Opus 4.6 at a regional endpoint. Their shared ticket asks whether both can move to Claude Opus 5.6 with the same edit.

The model ID is indeed shared: Anthropic managed and Google managed both take

```text
claude-opus-5-6
```

The translation checker has one more job. Google managed regional endpoints don't serve Claude Opus 5.6, so its client has to point at a global or multi-region endpoint. This applies to code arriving from Claude Opus 4.6, Claude Opus 4.5 or Claude Opus 4.1. Matching IDs don't settle request contents either: with only the ID changed, requests that worked before can return a 400 error on Claude Opus 5.6.